`agentPushNotifEnabled` is a Claude Code setting that lets Claude send a push notification to your phone when it decides to. `autoScrollEnabled` is an interface setting that follows new output to the bottom in fullscreen rendering. Both keys can go in any settings file: `~/.claude/settings.json`, `.claude/settings.json`, `.claude/settings.local.json`, or the managed settings your organization deploys.